**Extra text in a CLAUDE_CODE_SHELL_PREFIX log**

*Q: So I wrote a little wrapper for `CLAUDE_CODE_SHELL_PREFIX` that saves `$1` to a file. I expected tidy lines like `npm test`, but each Bash tool entry has a lot more in it. Did I mess something up?*

A: Your wrapper is fine. `CLAUDE_CODE_SHELL_PREFIX` wraps the shell commands Claude Code spawns and passes each command line to the wrapper in `$1`. For Bash tool calls, that argument holds the full shell invocation Claude Code assembles, environment setup included, and not only the command Claude ran. That's why `npm test` appears alongside other text. If your script compares `$1` with an exact command string, account for the additional content, and still re-evaluate the argument with a shell, as in `exec bash -c "$1"`.